**When to return `401` to Claude Desktop**

A `401` status is the right answer when a request from Claude Desktop carries a bearer token that fails verification. The token passes only if its signature validates against the JWKS (signing key set) of the organization's identity provider and its `iss`, `aud` and `exp` claims check out. Every other request gets refused with that status. These checks make up the authentication duty of a bootstrap server, the HTTPS endpoint an organization hosts to deliver per-user configuration.